A mistyped repository name slipped through the submission form of a translation agency's internal plugin portal. The Python backend wrapped its Claude Enterprise pre-import check in error handling, saw no HTTP error, and displayed a green tick.

Marketplace validation in the Plugins API puts content problems in the response body. The request succeeds with `valid: false` even when the repository or archive cannot be read at all, so the code must inspect the report.

```python
import anthropic

client = anthropic.Anthropic()

report = client.organization.plugin_marketplaces.validate_repository(
    repository_url="https://github.com/example-org/claude-plugins",
)
if not report.valid:
    print("Marketplace content failed validation")
```

`validate_repository` and `validate_archive` return the same object, of type `plugin_marketplace_validation_report`, so one handler covers both. It says whether `marketplace.json` is well-formed, which plugins a synchronization would skip and why, and which plugins carry warnings. An Enterprise Admin API key with `read:plugins` or `write:plugins` is required.